The ClickHouse connector for Claude supports browsing four things in ClickHouse Cloud: organizations, services, databases and table schemas. A user does this browsing by talking with Claude in natural conversation. The connector's tool list in the Claude marketplace includes two tools named for organizations, two for services, one for databases and one for tables:

```
get_organizations
get_organization_details
get_services_list
get_service_details
list_databases
list_tables
```